Tagging every play in a match video takes a sports analytics tool around ten minutes. The developer's first reply to `claude-opus-5-6` is a plain tool result reading "still running, check back soon", and he intends to attach the tags to that call afterward.

On the Claude Messages API, that plan fails. A first `tool_result` with no `status` is a final result, regardless of what its `content` says. The call is over and accepts no late results, meaning further `tool_result` blocks with the same `tool_use_id`.

Async tools depend on the field. Among `running`, `completed` and `failed`, only `running` makes a call async, and it has to be on the first result:

```json
{ "type": "tool_result", "tool_use_id": "toolu_01", "status": "running", "content": "Tagging job t-31 is still running." }
```

A request containing such a result also needs the wait tool (`wait_20261101`) in `tools`.